An answer to a legal question, delivered with the sources behind it and a statement of its limits, is what one skill in the AI Lawyer plugin is described as producing. Questions about what the law says, the usual working of a rule, or the options open in a legal situation are its intended use. The Claude marketplace listing calls this skill legal-research.